Clicks from a map-browsing real estate agent land slightly off. The developer has been adding the height of the browser's title bar to every position, and recalculating positions whenever Claude has just looked at a magnified part of the page.

Both adjustments are wrong for the browser use tool on the Claude API (`browser_toolset_20260801`). Its coordinates are viewport pixels, the pixel space of a full-viewport `screenshot`. The origin sits at the top left of the rendered page, and no desktop or window frame surrounds it, so no title bar offset applies.

The `zoom` member doesn't change that frame. The `region` Claude passes to `zoom` is in full-viewport pixels, and so are any coordinates Claude emits after receiving the zoomed image. The developer removes the window offset and the zoom conversion, and treats every `x` and `y` as a position in the full viewport.